**Delegation where one search would do**

Logs that show helper agents being started to look through a codebase, when one grep call would have answered faster, point to subagent overuse. A subagent is a specialized agent that receives delegated work, and spawning one is unnecessary when the direct route is enough. The model with a strong pull in this direction is Claude Opus 4.6. Developers on Claude Opus 5 should watch for it too, because that model hands off work more readily than its predecessors.